**Retrying when a Claude session in Slack never starts**

A queued session is waiting to run, but a session can also fail to start altogether. In that case another `@Claude` mention in the same Slack thread is the retry, and it is worth trying because the problem tends to be temporary. An admin is the next step only when the retry fails to start too. You can recognize the situation by the text Claude Tag, Claude's Slack app, leaves in the thread, which begins "Session failed to start" and explains that the session container never connected.